**Anthropic Go SDK: the version 2 migration guide**

The migration guide for the Anthropic Go SDK (`anthropic-sdk-go`) explains how to upgrade to version 2 of the SDK. It is published in the Claude API docs. The `anthropics/anthropic-sdk-go` repository has its own short migration page, but that page holds no upgrade steps and consists of a single instruction to follow the guide in the Claude API docs.